**Planning for loops that stop before the work is done**

Not every async tool loop on the Claude Messages API lasts until the last background call has reported back. A developer listing the early exits will probably include failed requests and errors during a wait, but the stop reason on Claude's response can end the loop too. Besides `max_tokens`, the value to plan for is `refusal`. After such an exit, stop the remaining work, close each running call with a `tool_result` whose `status` is `failed`, and save `messages` if the conversation will be sent again later.